Counting machines gave a film post-production studio a scare. Claude reaches its render-queue server through three hosts, an original one and two added later, yet the engineer's inventory turned up a single certificate authority (CA). Were two missing?

They were not. In an MCP tunnel deployment for Claude Enterprise, an added host uses the CA of its first host. During the tunnel check, where the engineer lists CA fingerprints and an Owner compares them with **Certificates** on the tunnel's page, the first host's fingerprint therefore stands for the hosts added to it.

Added hosts still matter in one way. If a CA replacement failed or isn't finished, or a CA was lost, a proxy on an added host might still serve the old server certificate. In that case the engineer adds the old fingerprint from the team's records.